A school-lunch ordering service has a parent-facing site in PHP and a menu-translation job in Python. Both will call Claude Opus 4.6 on Amazon Bedrock, and the developer's habit is to install whatever SDK release is newest.

Here the habit backfires. The latest Anthropic SDK defaults to API version `2026-10-21`, which Claude models numbered 4.6 or lower don't support on Bedrock; such requests can return a 400 error. Each language needs an upper limit on the version.

Python stays below version 2 and includes the Bedrock extra:

```bash
pip install -U "anthropic[bedrock]<2"
```

PHP stays below 1.0, and the same command adds the AWS SDK for PHP:

```bash
composer require "anthropic-ai/sdk:<1.0" aws/aws-sdk-php
```

Both commands install the last major version before `2026-10-21`. The caps differ, so copying Python's `<2` into Composer would be a mistake.